**Handling a call to a browser member you turned off**

An application that runs the Claude API's browser use tool needs a code path for calls to members it has withheld. The right response to such a call is an error result. This path is necessary because hiding a member tool from the definition sent to a supported model, for example `claude-opus-5-6`, does not rule out a call that names it. The hiding is done by the `enabled` field in the `configs` object of the `browser_toolset_20260801` entry.